**Is there a rule for turning a settings key into its env var name, or must I memorize each one? Asking about the identity, egress, and MCP settings of self-hosted Claude Managed Agents.**

A rule covers most of them: start with `CMA_`, uppercase the key, and turn each dot into a double underscore. Underscores inside a name stay single.

```text
agent_identity.published_key_files -> CMA_AGENT_IDENTITY__PUBLISHED_KEY_FILES
egress.gateway_enabled             -> CMA_EGRESS__GATEWAY_ENABLED
mcp.max_result_bytes               -> CMA_MCP__MAX_RESULT_BYTES
```

Some settings have no variable and go only in the YAML settings file. One is `mcp.private_hostnames`, the allowed MCP hosts that can resolve to a private address. Another is `agent_identity.direct.audiences`, the receivers that can get an agent token. Each of its entries has an `audience` URL and `urls`, the URL prefixes of that receiver's MCP servers.